**Q: So if I understand it, very early programs on other targets still make the asset-comps list, just without much research behind them?**

That's right. The asset-comps skill in Anthropic's anthropics/life-sciences repository keeps them at the two lowest of its four threat levels. Level 3, described as awareness with brief coverage, holds Phase I programs that aren't on the subject drug's target and early programs with an adjacent mechanism. Level 4 is catalog only, meaning listed with minimal research. It holds preclinical programs other than same-target ones, along with withdrawn or failed programs, unless a failure bears directly on the subject asset, which moves that program to Level 2.

The target qualifier matters: a still-active program on the same target is Level 1 at any stage.